**Q: What happens if I pick "Guided" when the multi-agent-swarm launch command asks how to define tasks?**

Guided starts iterative task creation. The command, shown in the command-development skill of Anthropic's plugin-dev plugin for Claude Code, tells Claude to loop over each agent from 1 to the count you chose earlier and ask four questions with the AskUserQuestion tool:

1. **Agent name**, with suggestions such as auth-agent, api-agent, ui-agent and db-agent.
2. **Task type**, chosen from Authentication, API Endpoints, UI Components, Database, Testing and Documentation.
3. **Dependencies**, meaning what this agent depends on.
4. **PR base**, the base branch for the PR: main, staging or develop.

The command says to store all of this task information for each agent.